Zingage, which automates home care agencies' back office with AI agents powered by Claude, has two capacity results listed in Anthropic's case study. One agency went from 4,000 to 8,000 managed care hours per week with the same team size. The platform also reached a 97%+ automation rate, a figure the case study limits to targeted workflows and to the point when Zingage is fully deployed.